**Code review: the keyword retrieval path in a Pinecone RAG notebook**

The Python code under review follows the Claude Cookbook's Pinecone retrieval-augmented generation recipe of February 18, 2024, written for the older claude-2.1 model. Claude proposes search keywords from a shopper's question, and each keyword is searched against a Pinecone index of Amazon product descriptions.

```python
client = anthropic.Anthropic(api_key=ANTHROPIC_API_KEY)

def get_completion(prompt):
    completion = client.completions.create(
        model="claude-2.1",
        prompt=prompt,
        max_tokens_to_sample=1024,
    )
    return completion.completion

results_list = []
for keyword in keywords_list:
    query_embed = vo.embed([keyword], model="voyage-2", input_type="query")
    search_results = index.query(vector=query_embed.embeddings, top_k=3, include_metadata=True)
    for search_result in search_results.matches:
        results_list.append(search_result["metadata"]["description"])
```

Here `vo` is the Voyage AI client, `index` is the Pinecone index, and `keywords_list` holds Claude's keywords.

**Claude call.** The helper matches the recipe: the client is built from an API key, the request passes `model`, `prompt` and `max_tokens_to_sample=1024`, and the text is read from `completion.completion`.

**Purpose of the loop.** Searching on generated keywords replaces a single search on the raw question. It casts a wider, more varied net over the index and gathers more relevant descriptions.

**Embedding arguments.** Search text, whether a keyword or the full question, uses `input_type="query"`. The stored descriptions were embedded with the same voyage-2 model under `input_type="document"`. The loop respects that split.

**Metadata.** Keep `include_metadata=True`. The loop reads `["metadata"]["description"]`, which is the original product text saved at upsert, the step that wrote the vectors into the index.

**Unused fields.** Besides `metadata`, every entry in `matches` has an `id` such as `description_1771`, a `score` and a `values` list, which was empty in the recipe's output. The response also includes `namespace`, empty in the example, and `usage`, which showed 6 `read_units` for the recipe's `top_k=5` question search.